A brand editor keeps the company's style rules and messaging notes in an internal wiki. A colleague suggests trying a plugin for content work, and the editor's first question is which wikis it can be connected to.

The marketing plugin in Anthropic's GitHub repository anthropics/knowledge-work-plugins puts such tools in its Knowledge base category. The placeholder for it in plugin files is `~~knowledge base`, and it means whatever tool the user connects in that category. Notion is the included server, pre-configured as an MCP server (a connector to an outside tool) in the plugin's `.mcp.json` file. Confluence and Guru are the other options named. An editor whose notes live in Notion has the server included from the start. One whose notes live in Confluence or Guru can use an MCP server for that tool, because the plugin describes workflows by category rather than by specific product.